**Q: We have a mature CI setup and want Claude to run as part of that pipeline when things happen in the repo. What's the right Claude Code feature?**

Use Claude Code's GitHub Actions integration, which runs Claude in your CI pipeline on repository events. A second feature reacts to repository events as well, so note the difference in where each one runs. A cloud scheduled task (formerly a routine, in research preview) can have a GitHub trigger for events such as pull requests or releases, but it executes on Anthropic-managed cloud infrastructure, or on your organization's self-hosted environment when routed there. Because you want Claude inside the CI pipeline itself, GitHub Actions is the match.